Claude Managed Agents is available in beta on three platforms: the Claude API, Claude Platform on AWS, and Claude Models on Google Cloud (Anthropic managed). The feature is not eligible for zero data retention (ZDR), with one exception: self-hosted Managed Agents under Legacy ZDR. Its sessions are stateful resources, and their transcripts persist until you delete them.